An office manager at an architecture firm mails one box of material samples most weeks, while the firm's sister company sends out large numbers of printed catalogs. He already works in Claude and wonders whether one setup could cover both jobs without opening a separate shipping site.

The Shippo connector, listed in the Claude marketplace, is meant for that range. It brings multi-carrier shipping to Claude, that is, shipping through many carriers such as USPS, UPS, FedEx and DHL, and it covers anything from a single package to high volume. The connector works against the user's own Shippo account, so the office manager's rate comparisons and label purchases run on the account that he signs in with. To start, he opens the Shippo listing, selects "Add to Claude", and signs in once with Shippo over OAuth.